Two partners at a small web agency both chose Fable 5.1 in Claude Code. Yuki, on a Max plan, now finds herself on Fable 5.2, while Sam, who uses a Console account, is still on 5.1.

On Pro, Max, Ultra, Team, and Enterprise plans, a `claude-fable-5-1` model saved in user settings moves to the `fable` alias, the short name that gives Fable 5.2 (Fable 5 in Claude apps gateway sessions). On Team or Enterprise plans the move waits for the organization's settings and may not happen at all. After the move, sessions start at Fable 5.2's default effort unless an effort level was set for that model, so Yuki should set one if she wants something else.

Sam was unaffected because Console accounts keep `claude-fable-5-1`. Third-party providers keep it too, as do project, local, or managed settings.